A successful create response does not mean that an agent is working or that its container exists. In Claude Managed Agents (beta), creating a session does not by itself begin any work, and the sandbox container is brought up at the moment the session first needs one. An application that creates a session and then waits for results may be waiting on a session that is merely registered. That is the outcome when the session was created without `initial_events`.